A real estate agent spends most afternoons at showings, away from her desk. She often thinks of research she wants done while standing in a driveway, and she texts notes to herself to act on that evening. On other days she hands off a job in the morning and has no idea how it is going until she returns to the office.

Claude Cowork, where Claude plans and executes multi-step tasks that a person describes, does not tie these moments to her desk. A Cowork task can be started from a phone or from any browser, and it can be checked on from those same places. Between showings, the agent can start the research task from her phone. Later she can look in on it from the phone again, or from a browser on whichever computer is at hand.